**What's the difference between a "deployment run" and a session in Claude Managed Agents? They sound like the same thing.**

They track different things. A scheduled deployment (Managed Agents is in beta) starts sessions for an agent on a cron schedule. Every time it tries to do that, the platform writes a deployment run, which is a record of the attempt itself. A session only exists when the attempt works.

Attempts can fail. The deployment's `environment` might have been archived, or session creation might be rate-limited. In those cases there is still a run record showing the failure. Use runs to answer "did the trigger succeed?" independently of the session lifecycle, and use sessions to answer "what did the agent do?"